**The 30-second pause limit in the Claude beta browser toolset**

Thirty seconds is the longest pause that a single call can request in the Claude beta Messages API's browser toolset, and 0 is the lowest accepted value. The length is expressed in seconds through a numeric `duration`, alongside which a `tab_id` can optionally be supplied. Both fields form `BetaBrowserWaitInput`, the input of the action named `wait`.

Input at the maximum:

```json
{ "duration": 30, "tab_id": null }
```